**Q: I figured code running in an agent's sandbox inherits the role of whoever started the session on self-hosted Claude Managed Agents. Right?**

That's a misreading of roles. A role limits only the requests a caller sends with their own token. Code that the agent runs can call the server with any credential that exists in its sandbox. The environment key is the one to watch: it can read events and post tool results in every session in its environment, not just the current one. Two practices follow. Give each session a sandbox of its own, and never let the environment key into that sandbox. The getting-started stack and the Kubernetes stack already do both.